A data administrator at an investment firm maintains the company figures that her colleagues load into Chronograph. A deal team wants Claude to tell them which companies missed their plans, and they ask her which part of the data that comparison will rely on.

In the Chronograph GP plugin from the Claude marketplace, the budget vs. actuals agent is `chronograph-budget-vs-actuals-variance`. It compares portfolio company actuals to plan by way of the Scenario field in Chronograph company metrics, and it flags the companies that are off plan. So her answer to the deal team is specific: the agent draws on company metrics in Chronograph, and the Scenario field is how it sets actual results against planned ones. The plugin is built for private capital GP (general partner) teams and works against their own Chronograph data.